**`system.message` availability, model by model**

`system.message`, the Claude Managed Agents (beta) event that appends system-level context for the current and later turns, works on a defined set of models:

- Claude Fable 5.2, Claude Fable 5.1 and Claude Fable 5
- Claude Mythos 5.2, Claude Mythos 5.1 and Claude Mythos 5
- Claude Opus 4.8 and later
- Claude Sonnet 5.5 and later
- Claude Haiku 5.5

Claude Sonnet 5 is not supported. The platform checks support against the agent's primary model only.